`model` on `ClaudeAgentOptions` in the Python Claude Agent SDK pins a run to a named model. For a scheduled job, the pin holds cost and review behavior where you set them until you choose to change them. Leave it unset and the SDK uses the environment's default model, which can change over time. The Claude Cookbook scheduled repository reviewer pins `claude-sonnet-5`.

```python
from claude_agent_sdk import ClaudeAgentOptions

MODEL = "claude-sonnet-5"
options = ClaudeAgentOptions(model=MODEL)
```